**Why the Cloud gateway login screen says to contact IT**

A developer who runs `/login` in Claude Code and lands on the Cloud gateway screen can't enter a gateway address by hand, because the screen has no URL field. The address has to come from configuration. If none was supplied, the developer sees a message to contact their IT administrator. If one was supplied, the URL appears on screen and pressing Enter connects to that cloud gateway. The setting that supplies the address, sparing people from typing it, is `forceLoginGatewayUrl`.